**Do L'Oréal employees still need a custom dashboard built every time they have a one-off data question? I figured the AI only sat on top of that process.**

They don't. With L'Oréal's Claude-based conversational analytics, employees can ask an ad-hoc question in natural language and query the data directly, with no custom dashboard built for that question. A multi-agent system orchestrated by Claude turns the question into data insights and visualizations. The Claude Platform case study on L'Oréal calls this a fundamental change in how the company's workforce can access and analyze information, and treats it as equally significant to the gain in accuracy.